In the `/pre-meeting` skill of Anthropic's Claude for Financial Advisors plugin, the portfolio analytics platform (for example BlackRock Advisor Center) reads a saved portfolio, so Claude lists the advisor's saved portfolios and saved households before creating anything. It keeps the two kinds distinct when reporting them: a portfolio whose name contains "Household" is still a portfolio. Both lists show saved objects only, and accounts synced from the custodian never appear. An empty result therefore means nothing has been saved for this household, not that the household is unknown.